**I've set `temperature` on Sonnet models for as long as I've used the Claude API. After changing the model to Claude Sonnet 5, I get a 400. Is my value out of range?**

The value isn't the issue: Claude Sonnet 5 doesn't accept the parameter. A request that sets `temperature`, `top_p`, or `top_k` comes back with a 400 error on this model. Your surprise is understandable, since this restriction is new for Sonnet-class models. As part of the migration, strip all three parameters from your requests to Claude Sonnet 5. If you were using `temperature` to get stylistic variety, move that job into the system prompt, with instructions that describe the tone and the kind of variation you want in the output.